**From requirements to builder calls: a coding assistant on Claude Managed Agents (Java SDK)**

A product spec lists eight settings. In Claude Managed Agents, four belong to the agent, a reusable and versioned definition, and four belong to the session that is started from it.

| Requirement | Params class | Builder call |
|---|---|---|
| Name | `AgentCreateParams` | `.name(...)` |
| Model `claude-opus-5-6` | `AgentCreateParams` | `.model(...)` |
| System prompt | `AgentCreateParams` | `.system(...)` |
| Toolset | `AgentCreateParams` | `.addTool(...)` |
| Which agent to use | `SessionCreateParams` | `.agent(...)` |
| Environment's ID | `SessionCreateParams` | `.environmentId(...)` |
| Async tools | `SessionCreateParams` | `.asyncTools(...)` |
| Session title | `SessionCreateParams` | `.title(...)` |

The upper half of the table becomes one call, shown here with the toolset's arguments elided:

```java
var agent = client.beta().agents().create(AgentCreateParams.builder()
    .name("Coding Assistant")
    .model(BetaManagedAgentsModel.of("claude-opus-5-6"))
    .system("You are a helpful coding assistant.")
    .addTool(BetaManagedAgentsAgentToolset20260401Params.builder()
        .defaultConfig(...)
        .addConfig(...)
        .addConfig(...)
        .build())
    .build());
```

The lower half is built as `SessionCreateParams` and handed to `client.beta().sessions().create(...)`. The async tools row is easy to misplace, because its name mentions tools and the toolset sits on the agent. Anthropic's minimal Java example enables it when the session is created:

```java
var session = client.beta().sessions().create(SessionCreateParams.builder()
    .agent(agent.id())
    .environmentId(environment.id())
    .asyncTools(BetaManagedAgentsSessionAsyncToolsEnabledParams.builder().build())
    .title("Quickstart session")
    .build());
```

Here `environment` is the object returned earlier by `client.beta().environments().create(...)`. The table has one exception: a session can override the model, system prompt and tools for that session only, through the `agent_with_overrides` form of `agent`.